An auditor is documenting how far Claude Code's protection of company-provided tools reaches, and what happens when the protecting code itself hits an error.

The guard is the `tool.list` hook of the sec-default mod, which shapes the session's tool pool. It matches tools by name and reads no tool's schema. It catches its own errors: whatever fails after it has the organization's listing, that listing stands. Only when that listing is unread does the hook refuse, and the engine then keeps the answer that stood.

The auditor should record the boundary as well. The guard holds on the listing alone. On a tool the organization added, a `tool.call` hook from a plugin a person installed still runs above the organization's own `tool.call` hook.